**Q: I assumed a good contribution to the Anthropic SDK for PHP would validate requests before sending them, fill in sensible defaults and throw on unrecognized enum values. Won't reviewers welcome that?**

No, they are told to flag it. REVIEW.md, the review instructions in anthropics/anthropic-sdk-php, lists these as issues to report as Important:

- a client-side copy of validation that the API does;
- code that validates, reorders, defaults or drops part of a request the caller built;
- code that fails on an enum member, union variant or field that this version of the SDK does not know.

Pre-validating a request and filling in defaults fall under the first two items, and throwing on an unfamiliar enum value falls under the third.